**Is Claude Managed Agents generally available yet? Also curious whether old session transcripts clear out by themselves.**

It is still a beta, both on the Claude API and on Claude Platform on AWS, and its beta header is `managed-agents-2026-04-01`. Transcripts don't expire by themselves. A session is a stateful resource, and its transcript remains stored until you delete it, so removing old ones is a step that you take. Managed Agents is also not eligible for Zero Data Retention (ZDR). That rule has one exception, which is self-hosted Managed Agents under Legacy ZDR.